While tidying her company's API client, Fatima decides to wrap the code from a refusal in a JSON object so she can attach options later. She wonders whether the wrapping alone alters anything, and whether it needs a special header.

In the beta Claude Messages API, `fallback_credit_token` carries the opaque token from a prior refusal's `stop_details`. It accepts a bare string or an object with `token` (1 to 2048 characters) and an optional `mode`. The object form requires the header `anthropic-beta: fallback-credit-2026-07-01`; without that header the field accepts the bare string only.

```json
{"fallback_credit_token": "TOKEN"}
```

```json
{"fallback_credit_token": {"token": "TOKEN"}}
```

These two bodies are equivalent, because the bare string and an object without `mode` both select `strict`, where a failing redemption is a 400. Wrapping an existing token therefore changes nothing by itself.